Strict tool use (`strict: true` on a Claude API tool definition) makes the arguments Claude sends to a tool follow that tool's JSON Schema. It is the right choice in four situations:

* Tool parameters have to be validated.
* You are building an agentic workflow.
* Function calls need to be type-safe.
* A tool is complex and has nested properties.